**I keep seeing "evidence management" in the compliance-tracking skill that ships with Anthropic's Operations plugin. What is actually supposed to be recorded there?**

Three pieces of information. Evidence management notes what evidence is needed for each control, where that evidence is stored and when it was last collected. It is one of the four compliance tracking components that the skill defines, along with control inventory, audit calendar and gap analysis. Evidence shows up in two of those as well: the control inventory documents control owners and evidence, and the audit calendar holds evidence collection timelines. The skill is in the anthropics/knowledge-work-plugins repository.